Enterprise Frontier Safeguards (EFS), in beta on Claude Models on Google Cloud (Anthropic managed), is turned on per workspace. Create a new workspace even if you have others, and note that the Default Workspace can't use EFS. Select the **Enterprise Frontier Safeguards** card, choose your bucket under both storage settings, add your key if you use one, and save once. You can do this during creation when the card is selectable there. Otherwise, create the workspace and finish on the Claude Console's Data retention page, switched to it; organizations with Legacy Zero Data Retention should not create it in that case. Send no requests until the setup check.